**Q: New to this. If I paste somebody's `server.json` into the MCP Inspector, do I get to see what it will run?**

Yes. In the MCP Inspector (v2) web client, an imported `server.json` launch is reviewed before it is saved. You are shown the exact command and the value of every environment variable. Runtime-control variables such as `NODE_OPTIONS` and `npm_config_registry` are flagged so they stand out, and you have to confirm before saving.

Some packages are rejected outright, namely those with an invalid environment-variable name or unsafe tokens. Read the review closely, because a stdio server you go on to connect runs as a process with your user's privileges.